**Q: One of our regions shows a retired bucket in the Google data controls for Claude on Agent Platform. We'd love to tidy up. Can we delete it now, or at least remove Anthropic's access?**

Not before its `expires_at` time. In the beta Claude API's Google-managed data controls, a `BetaGoogleManagedRetiredBucket` is a Cloud Storage bucket that a region has retired. Until `expires_at`, you must keep both the bucket and Anthropic's access to it as they were when the bucket passed verification. Deleting the bucket or removing Anthropic's access before that time would break this requirement. Retired buckets relate to customer-owned storage, the `storage` control that a user profile has for Claude on Google Cloud's Agent Platform.